**The Claude API rejected my browser driver's state report, yet the SDK passed it along without complaint. Shouldn't it have caught the problem first?**

Not for several tab rules. The beta browser toolset in the Python and TypeScript SDKs leaves these gaps when handling a state report (`_browser_state` in Python, `browserState` in TypeScript):

- It doesn't check that tab IDs are unique.
- It doesn't check the number of tabs.
- It checks only some of the time that one tab is active.

The API enforces those rules and rejects a report that violates them. Look at what your driver emits for duplicate tab IDs, the tab count and the active tab, and validate them in the driver before returning the report.